**Pairing Session: Getting a Subagent's Text on Screen with Claude Managed Agents**

Priya wanted to display a subagent's words as they were generated. In the Claude Managed Agents beta this uses live previews: `event_start` announces an event and `event_delta` carries its text before the buffered `agent.message`.

**Priya:** I get a 404 from `/v1/sessions/{sid}/threads/{tid}/events/stream`.

**Tomás:** That path doesn't exist. `/events/stream` is session level only. A thread's stream is here:

```
GET /v1/sessions/{sid}/threads/{tid}/stream
```

**Priya:** I changed it, the IDs are right, and it still returns 404.

**Tomás:** Then check the managed-agents beta header. Thread endpoints are beta-gated and don't exist for a request that lacks it.

**Priya:** That was it. With `event_deltas[]` set to `agent.message`, text is flowing. Why don't tool calls preview as well?

**Tomás:** Previews cover only assistant text, and only on the thread your connection reads. Tool use, tool results, MCP results and anything on another thread are never previewed on it.

**Priya:** Should I guard against an event starting twice, or a delta arriving after the message?

**Tomás:** Not within one connection. It emits at most one `event_start` per `event_id`, and the buffered event is the last thing it delivers for that `id`. Match by `id`, drop the preview and render the message.

**Priya:** Can I load the deltas from the thread's history tomorrow?

**Tomás:** No, they're never persisted. Both preview events exist only on the live SSE stream, so neither `GET /v1/sessions/{id}/events` nor any thread's event history contains them.